**Q: I added a report template to my skill's assets folder. How does Claude know when to use it?**

You tell it. In a custom Claude skill, each supporting file should be named in `SKILL.md`, the instruction file, at the step where Claude needs it. For your template, the step might read:

```markdown
Fill in `assets/report-template.md`
```

That mention is how Claude knows when to open the file. The same goes for anything in `references/` or `scripts/`: give the path at the point in the procedure where the file comes into play.

Also keep every file focused on one thing. If your template has picked up unrelated material, such as writing rules, split that into its own file and point to it from its own step.